# Code review: summarizing data-handling settings from the Compliance API

A Python script builds its own dictionary, `flags`, which maps setting names from `GET /v1/compliance/organizations/{organization_id}/settings` (Compliance API) to their Boolean values. It then writes a summary:

```python
summary = {
    "hipaa_everywhere": flags["hipaa_compliance_enabled"],
    "sensitive_data_removed": flags["content_redaction_enabled"],
    "prompts_inspected": flags["inference_hooks_enabled"],
    "own_key": flags["cmek_enabled"],
    "logged": flags["compliance_api_logging_enabled"],
}
```

**`hipaa_everywhere` overstates its input.** `hipaa_compliance_enabled` only says that the organization has the HIPAA configuration. Claude Code and Cowork in local mode are covered by `hipaa_claude_code_cowork_restrictions_enabled`. Unified Claude, Claude Code cloud sessions and other cloud features are covered by `hipaa_full_configuration_enabled`, which is false while zero data retention applies to Claude Code. Those two are reported for Claude Enterprise organizations.

**`sensitive_data_removed` is the wrong label.** `content_redaction_enabled` means that content redaction applies to the organization, not that Claude strips sensitive data from conversations. It is also not a switch that admins can flip, because it depends on arrangements with Anthropic such as the HIPAA configuration or organization-wide zero data retention.

**`prompts_inspected` reads the wrong setting.** `inference_hooks_enabled` shows that Inference hooks are allowed, and `inference_hooks_configuration` shows whether prompts are inspected.

**`own_key` and `logged` can raise `KeyError`.** `cmek_enabled`, which says whether the organization uses a customer-managed encryption key (CMEK), is reported for Claude Enterprise organizations. `compliance_api_logging_enabled`, which says whether the organization's activities are recorded for the Compliance API, is omitted on plans without the Compliance API. Use `flags.get(...)` for both.

If the summary later adds `frontier_data_use_enabled`, describe it as whether the frontier services data use setting is on.